Claude Sonnet 4.5 and subsequent Claude models had improvements introduced into their training through Anthropic's work with Diode Computers, a maker of custom circuit boards. The goal was for those models to better auto-generate reference designs for circuit boards. Anthropic's December 12, 2025 article presents this step as following from a well-defined task and clear criteria for judging success and failure on it.